**What `async_mcp_tool` hands to the tool runner**

In Anthropic's Python SDK, `async_mcp_tool` takes two arguments: a tool listed by a Model Context Protocol (MCP) server and the MCP client session connected to that server. It returns a Claude API tool. The converted tools go into the `tools` argument of `client.beta.messages.tool_runner()`, the SDK's tool runner, which executes tool calls automatically. The helper is meant for applications that manage their own MCP connection, such as one to a local stdio server, and it ships in the `mcp` extra, which needs Python 3.10 or later.

```python
from anthropic.lib.tools.mcp import async_mcp_tool

tools_result = await mcp_client.list_tools()
claude_tools = [async_mcp_tool(tool, mcp_client) for tool in tools_result.tools]
```